Anti-drug antibodies can be driven by a drug's own sequence, by immune modulation from target engagement, or by impurities, host-cell proteins and aggregates. In each case a T-cell-dependent response is the root cause, according to a 2020 consensus. For HLA-II prediction, the thresholds reference of the binder-gauntlet skill points to IEDB tools and to DTU's NetMHCIIpan 4.x, which carries an academic licence. The consensus paper is Jawa et al. in Front Immunol.